Hana has written several Claude integrations with custom tools, so when she adds internet search to a newsroom helper she starts copying her usual scaffolding: check why the model stopped, run the tool, send the output back, repeat. None of that is needed if she uses one of Claude's server tools, which are tools that Anthropic runs on its own infrastructure, such as web search, code execution and web fetch.

For calls to server tools on Claude Platform there is no agent loop. Claude calls the tool by itself, and the result arrives inside the same response. Hana's code does not switch on `stop_reason` and does not push tool results back. She makes one `messages.create` call with the tool declared in `tools`, then reads the blocks in the response's `content`, which already include the outcome.